**Q: I generate `mcp_servers` entries in a loop and lazily call each one "mcp". Any harm in that?**

Yes, that breaks a rule of the MCP connector, the beta feature that links the Claude Messages API to remote Model Context Protocol (MCP) servers. The `name` of each entry in `mcp_servers` is a required, unique identifier, so two servers can't share "mcp". The name is also the link to the tool configuration: exactly one MCP toolset (an entry of type `mcp_toolset` in the `tools` array) must reference it through `mcp_server_name`. Zero toolsets is too few and two is too many. In your loop, give every server its own name and emit one matching toolset per server:

```json
{"type": "mcp_toolset", "mcp_server_name": "example-mcp"}
```